Viewing, replacing, creating and inserting all arrive from Claude 4 and later models under one tool name, so the application must look at the `command` field to know which operation is wanted. In Python, the name is tested first and the command second, with `text_editor_tool` standing for the object the developer implements:

```python
def run_tool(tool_name, tool_input):
    if tool_name == "str_replace_based_edit_tool":
        command = tool_input.get("command", "")
        if command == "view":
            return text_editor_tool.view(tool_input.get("path", ""))
        # ... handle str_replace, create and insert
```

The `str_replace` branch calls `text_editor_tool.str_replace(path, old_str, new_str)`. This dispatcher is the handler pattern for the Text Editor Tool, version `text_editor_20250728`.